An industry analyst updating a report finds two descriptions of how far Anthropic's protections for business customers have rolled out and needs to sort out which applies. Both appear in Anthropic's interview with Meir Amiel, Salesforce's President and Chief Trust and Infrastructure Officer, published on December 18, 2026, and they come from different speakers.

In his answers, Amiel said Salesforce was part of the private beta of Claude's Enterprise Frontier Safeguards. What encouraged him, he said, was that Salesforce and Anthropic had been able to work together on security and privacy capabilities "at the architecture level, not just the policy level." Anthropic's closing note on the article then described Enterprise Frontier Safeguards as "now in public beta." The analyst can therefore record that Salesforce took part in the private beta, by Amiel's account, and that the offering had reached public beta by the article's publication.